**Organization settings and running tool results that block a thread**

A 404 error can come back from the Claude Messages API when a continue request carries a `tool_result` marked `status: "running"`, or a follow-up block for a call that was marked that way. This is the partial limit on async tools. Two organization settings impose a complete limit: with Inference hooks on, or with HIPAA readiness enabled, the server-held conversation feature can't be used. These restrictions apply to message threads, the beta behind the header `message-threads-2026-08-12`.